**What does prompt caching cost on a different Claude model?**

Reading from the prompt cache costs $0.25 per million tokens on Claude Mythos 5.1, the model limited to verified organizations. Writing costs $12.50 per million tokens for the 5m cache and $20 for the 1h cache. Those amounts belong to that model, and the price of a cache read differs by model, so they should not be reused when budgeting for Claude Opus 5.6 or Claude Haiku 5.5. The place to check prompt caching rates for Claude models is https://platform.claude.com/docs/en/about-claude/pricing, the Pricing page of Claude Platform.